How many tokens does an agent carry before the user has said anything? In the Claude Cookbook's "Cost Optimization on the Claude API" guide, the answer is the size of the agent's prefix: the system prompt and the tool schema, which are fixed. For the guide's claims adjuster agent, that includes an underwriting manual of about 12K tokens. The Python notebook measures this starting weight with `count_tokens`.